Models that strip previous thinking blocks, including Claude Haiku 4.5 and Sonnet models before Claude Sonnet 4.6, bill thinking once, as output tokens, when it is generated. The blocks are not carried forward as input to later turns, which preserves token capacity for conversation content. Developers need not remove them, as the Claude API strips them automatically if they are passed back. With tool use, a thinking block is returned with its tool results and stays until the next user turn.